**Q: We run Claude Code against Amazon Bedrock on one team and Google Cloud's Agent Platform on another. Who holds the encryption keys, and can we supply our own?**

Encryption at rest for Claude Code data is determined by the model provider, and both of yours offer a customer-managed option.

* **Amazon Bedrock** encrypts with AES-256 using AWS-managed keys. Customer-managed keys are available through AWS KMS.
* **Google Cloud's Agent Platform** uses Google-managed encryption keys. CMEK (customer-managed encryption keys) is available.

Each team can therefore rely on keys managed by its cloud provider or choose keys that you manage: AWS KMS for the Bedrock team and CMEK for the Agent Platform team.